**Prerequisites and commands for provisioning the road trip planner**

Provisioning needs `ant` at version 2.0 or later, plus `jq`. With both present, two commands in order do the work: `npm install` brings in the dependencies, and a setup script then runs `ant apply` with `--yes` to create the Claude Managed Agents resources the app uses. That script is `./agents/setup.sh`, part of the road trip planner at `managed-agents/roadtrip-planner` in the `anthropics/claude-quickstarts` repository.

```bash
npm install
./agents/setup.sh
```